**Before and after: repairing a draft `POST /v1/agents` request**

A developer drafted this body to create an agent, the stored configuration that Claude Managed Agents sessions run from:

```json
{
  "agent": {
    "model": "claude-opus-5-6",
    "effort": "high",
    "system": "You summarize build failures."
  }
}
```

Three things do not match the API. The `agent` wrapper should go, because `model`, `system`, `tools` and the other fields are top-level. The required `name` string is missing. And `effort` is in the wrong place, since it lives inside `model`. The repaired version:

```json
{
  "name": "Build failure summarizer",
  "description": "Explains why a CI build failed",
  "model": {"id": "claude-opus-5-6", "effort": "high"},
  "system": "You summarize build failures.",
  "metadata": {"team": "infra"}
}
```

**The `model` field.** It takes either a bare model ID string or an object shaped `{id, speed?, effort?, inference_geo?}`. Setting any of those three options calls for the object. Had the developer wanted none of them, `"model": "claude-opus-5-6"` would have been enough.

**The descriptive fields.** `name` is the human-readable label and the only required one of this group. `description` is an optional string about the agent, `system` is an optional string holding the system prompt, and `metadata` is an optional object of arbitrary key-value pairs. The `team` key above is the developer's own choice.

**The next change.** The developer plans to add an MCP server, which touches two optional top-level arrays. The connection to the server is declared in `mcp_servers`. The MCP toolset is added as an entry in `tools`, alongside the agent toolset and any custom tools.